A graduate student in clinical language processing wants to score her extractions against a well-known 2010 benchmark, but that benchmark expects one label per finding and her output has three fields.

The clinical-note-extract skill in Anthropic's anthropics/healthcare repository defines a deterministic projection for this. For benchmark scoring against the i2b2/n2c2 2010 assertion task, it maps its `presence`, `temporality` and `experiencer` axes onto that task's flat 6-class label, checking conditions in order:

```
if experiencer != patient        → associated_with_someone_else
elif temporality == hypothetical → hypothetical
elif presence == absent          → absent
elif presence == possible        → possible
else                             → present
```

The first match decides. "No family history of early CAD." is `absent` on presence, yet it projects to `associated_with_someone_else` because its experiencer is `family_member`. "Rule out PE." projects to `hypothetical`, and "Denies chest pain." projects to `absent`.